**Q: New to this. What's Anthropic's overall lesson about automated code review, and who picks it up when the build pipeline breaks?**

Jason Clinton, Anthropic's Deputy CISO, states the lesson as his enduring principle for the Test (CI, continuous integration) stage in his July 21, 2026 article. Automated reviews are a different type of risk, and that risk is controlled differently: through multiple gates and through agents with separate context windows. Humans stay in the loop, though they may sit at different places in the lifecycle depending on the nature of the codebase.

Breakages go first to Claude Tag, the product whose internal version merges more than half of all code at Anthropic. In the article's words, "When CI does break, Claude Tag acts as our first responder for CI/CD failures."